`metadata` and `name` are two top-level fields of the Claude API's `UserProfile` object, the record of an end-user or company that a platform serves. `metadata` stores arbitrary key-value pairs, up to 16 of them, with keys of at most 64 characters and values of at most 512. `name` is the entity's real-world name, whether a company or an individual, and reads `null` until the platform supplies one. On a profile whose `access_type` is `passthrough`, meaning a company the platform resells Claude access to, `name` is that company's name.

```json
"metadata": {},
"name": "Example User"
```